Tool calls in a warehouse-picking assistant have to match their definitions, so the developer plans to set `strict: true` on each tool sent to the Claude Messages API. The organization has legacy zero data retention (Legacy ZDR), and the matching row of Anthropic's feature eligibility table reads "Yes (qualified)" where a plain "Yes" was hoped for.

The feature can be used under Legacy ZDR. "Yes (qualified)" marks features that retain a minimal, documented set of technical data, and that data does not include prompts or Claude's outputs.

Strict tool use falls under the structured outputs row because it uses the same grammar pipeline. What is kept is the JSON schema, cached for up to 24 hours since last use. The pickers' questions and Claude's replies are not stored.